# Three ways a TRES Finance export goes wrong, compared

The tres-report-create skill for Claude Code describes two error channels for TRES Finance reports plus one failure that raises no error at all. Each shows up in a different place.

| | Rejected trigger | Failed generation | Silent failure |
|---|---|---|---|
| Trigger response | HTTP 400 | 200 | 200 with `errors: null` |
| Where it shows | `error` / `error_type`; GraphQL `errors` empty or absent | report ends with `status: ERROR` | lookup by `exportName` returns empty `results` |
| Example cause | wrong variable type | missing required filter | inline literals, a renamed variable like `$ef`, a missing required param |

**Rejected trigger.** Variable types are strict: `outputFormat` must be `ReportOutputFormat`, `timestamp_*` variables must be `DateTime`, and list filters must be `[String]`. A wrong type yields HTTP 400 and no report. Any non-empty `error` counts as a hard failure.

**Failed generation.** The `COST_BASIS_INVENTORY` report, triggered through the `transaction` query, needs exactly one `children_Asset_AssetClass_In` value or it ends in an error. A related trap is `ROLLUP_BREAKDOWN`, which comes back empty when `identifier_In` is omitted.

**Silent failure.** The export is a side effect of a query, so a slightly malformed request can be accepted while nothing is created. The skill makes its Step 1c, a lookup of the row by exact name, mandatory right after each trigger and before any success is reported. An empty result is not "in progress". Claude is instructed to verify that parameters are variables rather than literals, named exactly `exportName`, `exportFormat`, `currency`, `outputFormat` and `timestamp_*` and correctly typed, then try once more. With still no row, it tells the user that creation failed silently and stops.

Two of the three cases begin with a 200, and the skill forbids treating that status alone as success.